After moving a translation agent to a newer model, a developer finds that options tuned months ago have vanished from its configuration. The update sent only the new model's ID.

In Claude Managed Agents (beta), an agent's `model` field can hold more than the ID. It may also carry `effort` (the effort level), `speed` (`"fast"` for fast mode) and `inference_geo` (a pin on where inference runs). An update to a new model replaces the entire `model` value, so every setting left out is reset.

The developer should retrieve the agent, read its current settings, and resend those worth keeping. In the Python SDK, with the retrieved agent in `agent`:

```python
updated_agent = client.beta.agents.update(
    agent.id,
    version=agent.version,
    model={
        "id": "claude-opus-5-6",
        "effort": "medium",
        "inference_geo": "us",
    },
)

print(updated_agent.model)
```

The printed value shows the agent's `model` after the update.